Shortened links are common in the event listings that a concert-calendar agent reads. The agent runs on Claude Managed Agents, and its developer put the link-shortener's domain on the allowed list of the agent's `web_fetch` tool, yet many fetches are still refused.

Two lists govern each fetch. On October 20, 2026, the `web_fetch` tool in Claude Managed Agents began following the organization's web fetch domain restrictions, which admins set on the **Capabilities** page of the Claude Console. A URL must pass the organization's list and also the `allowed_domains` or `blocked_domains` list on the agent's `web_fetch` tool.

The rule includes a URL reached by a redirect, so the venue site behind a short link has to pass both lists as well. The developer adds the destination domains to the tool's `allowed_domains` and asks an admin to confirm that the organization's list permits them.